Ten is the most active tunnels a Claude Platform organization can have, counted over all its workspaces together. The count visible on screen can be lower, because each tunnel is created in one workspace, and only the current workspace's entries appear in the MCP server picker for Claude Managed Agents and in the Claude Console list. Adding workspaces therefore doesn't raise the cap on MCP tunnels.